Going from a resolved ticket or common question to a finished knowledge base draft takes four stages in Anthropic's customer-support plugin. Claude first works out what the supplied material says, then drafts the article, then generates it together with metadata, and finally offers follow-up options to the user. This sequence is the workflow laid out by the plugin's `/kb-article` skill.